**I've collected the Cargo features of the Anthropic Rust SDK: `admin`, `schemars`, `bedrock`, `aws`, `vertex`, `google-cloud`, `foundry`, `opentelemetry-0_33`, `test-util` and `native-tls`. That's the whole set, correct?**

Not quite. Those ten are real features, covering the Admin API, JSON schemas for structured outputs, the cloud platform clients, OpenTelemetry spans, a mock client, and the system's TLS library. The `anthropic` crate has more than these, though. To see the rest, open the crate's reference at https://docs.rs/anthropic.

When you find one you want, enable it with `cargo add anthropic --features <feature>`. The SDK is in beta, and minor releases before version 1.0 can include breaking changes.